Rafael teaches a web development course and pays for Claude Pro, while the agency he freelances for is on a Team plan. He wants to try having Claude Code run a job by itself and needs to know whether either account qualifies and where to begin.

The feature is routines: Claude Code automations configured once with a prompt, repo and connectors, then run on a schedule, from an API call or in response to an event. At their launch in research preview on April 14, 2026, routines were available to Claude Code users on Pro, Max, Ultra, Team and Enterprise plans, provided Claude Code on the web was enabled. Both of Rafael's plans were on that list. He can create a routine at claude.ai/code or from the Claude Code CLI by typing:

```
/schedule
```